# Timeline: how the run1-toml rulebook was amended

examples/run1-toml/RULEBOOK.md in anthropics/code-migration-kit-with-claude-code is the "Translation Rulebook — Python (toml 0.10.2) → TypeScript". It is kept as a run artifact, not a runnable demo, from the kit's first dogfood run on the MIT-licensed PyPI package toml 0.10.2. Its amendment log records how the rules grew.

**Standing rule for changes.** Any question that two agents could answer differently belongs in the rulebook, which agents read in full before coding. During loops they cannot edit it: amendments are queued, and the human or orchestrator applies them at gates.

**After the inventory: A1.** An UNKNOWN inventory row at encoder.py:227, confirmed by skeptic review, exposed a missing mapping. The InlineTableDict sentinel (decoder.py:631) relies on dynamic multiple inheritance at line 644, which TypeScript cannot express. A1 mapped it to a Symbol brand set on the plain object and checked by `isInlineTable()`:

```ts
const INLINE_TABLE = Symbol('toml.inline_table')
```

A class was passed over because the value has to satisfy both isTable() and the mapping of dict to a plain object.

**After the stress test: A2.** Ten amendments came from diff-report.md. Several gave shared logic a single home. The `_py_type` helper and the `_repr` helper (emulating %r) were placed in tz.ts, and fan-out files must import `_repr` and never re-derive it. isTable() was exported from decoder.ts and defined as true when Object.getPrototypeOf(v) is Object.prototype or null. Type-keyed dispatch dicts became a Map keyed by `_py_type` tags plus constructor refs for classes. Decimal was dropped because the number path covers it, and the numpy/pathlib encoder subclasses were preserved as no-op shims under their original names.